# Worked example: pricing a move from Claude Opus 5 to Claude Fable 5.2, with and without fast mode

Suppose a Claude API workload uses 10 million uncached input tokens, 2 million output tokens and 50 million prompt cache read tokens. The counts are held equal across models for comparison, and cache writes are left out. Prices are USD per million tokens.

| Item | Claude Opus 5 | Claude Fable 5.2 |
|---|---|---|
| Input | 10 × $5 = $50 | 10 × $8 = $80 |
| Output | 2 × $25 = $50 | 2 × $40 = $80 |
| Cache reads | 50 × $0.50 = $25 | 50 × $0.20 = $10 |
| Total | $125 | $170 |

Fast mode, requested with `speed: "fast"`, has its own rates. Input and output alone come to 10 × $10 + 2 × $50 = $200 on Claude Opus 5, and 10 × $16 + 2 × $80 = $320 on Claude Fable 5.2. Claude Mythos 5.2 has the same $16 and $80 fast mode rates on the Claude API.

Enabling it differs too. Claude Opus 5 offers fast mode as a research preview behind the `fast-mode-2026-02-01` beta header. Claude Fable 5.2 and Claude Mythos 5.2 accept it in Messages API requests with no header, and Claude Fable 5.2 requests that still carry the header continue to work.

On other platforms, Claude Fable 5.2 takes `speed: "fast"` on Claude Models on Google Cloud, in both the Anthropic managed and Google managed offerings. Google Cloud sets the prices for the Google managed one. Microsoft Foundry deployments hosted on Anthropic use a `claude-fable-5-2-fast` deployment with `speed` omitted. Drop `speed: "fast"` in Claude Managed Agents, and anywhere the target model has no fast mode.